**We signed the ZDR terms already. Does that cover EFS?**

**Q:** Our customers will apply to Anthropic themselves for Enterprise Frontier Safeguards (EFS). We accepted the zero data retention terms a while back, so I figure there's nothing more to accept, and we just run the normal onboarding?

**A:** Neither assumption holds. You must accept the EFS terms when you set up your organization on Claude Platform, even if you already accepted the zero data retention (ZDR) terms. Onboarding also differs for customers who apply directly to Anthropic. A separate flow replaces the usual three steps of checking eligibility, creating and marking the user profile, and waiting for approval. You don't need the eligibility list or the matching script. This path applies if Anthropic told you that your customers apply directly.